**How to supply an Anthropic API key, as recorded in the July 2024 RAG cookbook evaluation**

The Claude Cookbook's Retrieval Augmented Generation guide, published July 2, 2024, tested its pipeline on questions about the Claude documentation. Several judged answers in its evaluation output describe how to configure access. The steps below reflect that output as of that date.

1. **Pass the key when creating the client.** The Anthropic client accepts the key through the `api_key` parameter at initialization. One answer that was judged correct showed client creation in both Python and TypeScript.

2. **Or rely on the environment.** Set the `ANTHROPIC_API_KEY` environment variable and create the client without a key. The client uses that variable by default when no key is passed.

```bash
export ANTHROPIC_API_KEY="your-key-here"
```

3. **Set a key for a single cell.** The cell-based CLAUDE function takes a prompt and a model, and API parameters follow them as additional arguments. To use a particular API key in one specific cell, pass it with "api_key".

4. **Note the recorded address range.** The same evaluation output gave Anthropic's IPv6 address range as 2607:6bc0::/48. That value was the reference answer at the time of the July 2024 guide.

The first two steps are alternatives for the Anthropic client: an explicit `api_key` argument, or the `ANTHROPIC_API_KEY` fallback. The third applies to the CLAUDE function, where the key is scoped to the cell that names it. Running the RAG guide itself requires a second key, from Voyage AI, which supplies the embeddings.